**Checklist for a tool-using agent whose thinking vanished**

Two questions narrow things down when a Claude API agent that uses tools returns no thinking block. Did the code alter the thinking setting partway through a tool loop? The API can then discard thinking for that request and report no error, so move the change to a point between turns. Did the request force a tool call? A forced call comes first in the response. Replace `any` or the named tool in `tool_choice` with `auto`, and describe in the prompt when the tool should be used.